Legal Builder Hub is a Claude plugin that finds, reviews, installs, and updates community-built legal skills from registries like Lawvable. Skills are reusable, encoded workflows that teach Claude to complete specific tasks in a repeatable way. Every install goes through a security review, a license gate, and a freshness check. Anthropic calls Legal Builder Hub "the trust layer for the open legal skills ecosystem."